**Q: Some Claude API responses are huge. Does the `ant` CLI offer anything nicer than scrolling through pages of JSON?**

It has an interactive explorer, a fold-and-search TUI (terminal user interface) made for browsing large responses. The controls are few:

- Arrow keys expand and collapse nodes.
- `/` starts a search.
- `q` exits.

List and retrieve commands open the explorer on their own when they're connected to a terminal. To ask for it explicitly, pass `--format explore`:

```bash
ant models list --format explore
```

When a list or retrieve command is piped, the default changes to indented JSON. If you'd like plain output at the terminal, choose another value for the same flag, such as `--format json` or `--format yaml`.